**`processed_at`, `processedAt` and `ProcessedAt`**

`processed_at` records when an event in a Claude Managed Agents (beta) session finished processing, and every event in the history carries it. Java and PHP spell it `processedAt`; C# and Go use `ProcessedAt`. For an event you sent that is still queued behind earlier events, the value is `null`, which surfaces as `None` in Python and Rust, `nil` in Ruby, `Optional.empty()` in Java and `time.Time{}` in Go. Three event types are exceptions: `user.define_outcome`, `user.custom_tool_result` and `user.tool_result` are processed on receipt, so their echo already holds a timestamp.